**Login succeeds in the browser, then the app refuses it**

Employees at Giacomo's engineering firm start their gateway login at one company host and finish it on another. The browser part goes well, but the desktop app rejects the final hand-back because of the host that it came from.

Claude Desktop on third-party (3P) accepts the authorization URL's host as the referrer of the sign-in callback. When the app rejects a callback because of its referrer, the app log names the rejected host. Giacomo reads the hostname there and adds it to `additionalRedirectReferrerHosts` in the `inferenceGatewayOidc` object. The attribute is a space-separated list of hostnames that are accepted besides the authorization URL's host:

```
additionalRedirectReferrerHosts: "login2.example.com mfa.example.com"
```

`inferenceGatewayOidc` is deprecated in favor of `inferenceIdpOidc` with `inferenceCredentialKind: "external-idp"`; the original key keeps working, and no end date has been set.